**Where do my answers about my role and connectors end up after the first privacy-legal setup questions?**

They go into the practice profile, the CLAUDE.md file that the privacy-legal plugin's other skills read from. After the opening questions about who uses the plugin and what is connected, the cold-start-interview skill (in Anthropic's claude-for-legal repository) writes two sections, `## Who's using this` and `## Available integrations`. Both are placed immediately after the `## Who we are` section.

The skill also updates the `## Outputs` section so that the work-product header is conditional on the user's role. A lawyer's outputs carry "ATTORNEY WORK PRODUCT," while a non-lawyer's are framed as research for attorney review.